**Q: I'm scripting membership for a Zoom chat channel and only want to use the channel ID in the path. What are my options for adding and removing people, and can whole groups be invited?**

The Chat Channels tag of the Zoom Team Chat API covers both, according to the Team Chat reference in the partner-built Zoom plugin for Claude (anthropics/knowledge-work-plugins).

On `/chat/channels/{channelId}/members`, GET lists members (`listUserLevelChannelMembers`), POST invites them (`InviteUserLevelChannelMembers`, with a capital I) and DELETE batch removes them (`batchRemoveChannelMembers`). One member is removed with `DELETE /chat/channels/{channelId}/members/{identifier}`.

Groups have their own paths. On `/chat/channels/{channelId}/members/groups`, GET lists group members and POST invites them. Removal uses `DELETE /chat/channels/{channelId}/members/groups/{groupId}`.